A prefix break happens when the Claude API recomputes the system prompt, tools and messages before a replayed thinking block and finds that they differ from the record in the block's `signature`. Blocks from a model without preserved thinking hold no such record, so a capture made on that model cannot show a break, whatever the application edits. A team moving to Claude Fable 5.2 has to capture its test conversations on Claude Fable 5.2, then verify this in the model ids that the replay script `drop_block_probe.py` prints.